**Sessions as event logs in Claude Managed Agents**

Anthropic's Research Desk workshop, in the anthropics/cwc-workshops repository, presents a Claude Managed Agents conversation as an event log. Several exchanges between the workshop app and its head-of-research agent follow from that idea.

*Writing to the log.* A chat message is an event that the app appends. Sending one means adding a single `user.message` event to the head's session. The workshop leaves this as TODO(workshop-1), in the `sendToHead` function of `src/lib/orchestrator.ts`.

*Reading the log.* A session is read by streaming its events. TODO(workshop-2), in `src/app/api/desk/stream/route.ts`, opens the stream with

```ts
client.beta.sessions.events.stream(...)
```

and passes every event on to the browser as an SSE frame.

*Where the log lives.* The session is held at Anthropic, not in the browser. In Act 1 a participant can close the tab, open it again, and find the conversation intact. The workshop describes that durable event log as "the whole workshop in miniature."

*Tool calls as events.* Custom tools use the same channel. A custom tool is a name plus a JSON schema, and the developer's own server does the actual work. TODO(workshop-4) defines the head's `dispatch_analysts` tool. TODO(workshop-7) supplies the answer: the server responds to the `agent.custom_tool_use` event with a `user.custom_tool_result` event. That reply is required because in the `requires_action` state the platform waits on the developer's server.